**Can upgrading to `anthropic` Python SDK 1.x break our monitoring without raising a single error? I want to know what to watch for before deploying.**

Yes, it can. SDK 1.x sends requests through `httpx2`, the maintained fork of `httpx`. Tools that observe or stub HTTP by patching `httpx` still import fine, but they silently stop seeing the SDK's requests. Examples are OpenTelemetry's `HTTPXClientInstrumentor`, Sentry's `httpx` integration, `respx`, `pytest-httpx` and `vcrpy`. The symptom is traces, APM data or HTTP mocks that no longer cover Claude API calls.

The fix is one call that makes `import httpx` resolve to `httpx2` for the process:

```python
import httpx2

httpx2.alias_httpx()
```

Make the call before those tools or `httpx` are imported. Use it in applications and test setups, never on a library's import path.